**Q: Which files does the litigation-legal `matter-briefing` skill read, and how does it know what "high risk" means for my company?**

The skill, from Anthropic's claude-for-legal repository, loads four files under `~/.claude/plugins/config/claude-for-legal/litigation-legal/`, where `[slug]` is the matter's identifier:

- `matters/_log.yaml` holds the matter's structured row.
- `matters/[slug]/matter.md` holds the narrative intake.
- `matters/[slug]/history.md` holds the event log.
- `CLAUDE.md` holds the risk calibration and relevant stakeholders.

That last file answers your second question. The risk calibration in `CLAUDE.md` is loaded so that "risk: high" means something specific rather than generic when it appears in the briefing.